**Decision guide: choosing a threat level in asset-comps**

The asset-comps skill in Anthropic's anthropics/life-sciences repository gives each competitor of a subject drug asset a threat level from 1, the highest research priority, to 4. A competitor fitting several levels takes the highest one its target, mechanism class or stage reaches. SOC means standard of care.

**Was the program withdrawn, discontinued or failed?** It is never Level 1, whatever its target or stage. Assign Level 4, or Level 2 if the failure bears directly on the subject asset.

**Is it a direct threat?** Level 1, researched exhaustively, applies to:
- still-active same-target programs at any stage
- target-specific SOC, meaning marketed competitors with the same mechanism
- Phase III programs and programs under regulatory review in the indication
- programs ahead of the subject asset, a test limited to the same target or mechanism class
- drugs approved in the indication and in current use that a patient could get instead, whatever their mechanism, with approved biosimilars and generics counted under their originator

**Is it an older generic that patients usually try first?** Modafinil in narcolepsy and allopurinol in gout stay at Level 2 unless they share the subject asset's target or mechanism, which makes them Level 1.

**Is it important context?** Level 2, with moderate research, takes Phase II programs, adjacent mechanism programs at Phase II or later, and baseline SOC. Baseline SOC covers approved drugs now little used and treatments the subject asset would be added to or used after, such as methotrexate in rheumatoid arthritis.

**Is it early?** Level 3, with brief coverage, takes Phase I programs on other targets and early adjacent mechanism programs. Preclinical programs other than same-target ones are Level 4, listed with minimal research.